An online bookstore's recommendation service gets signed identity tokens (JWT-SVIDs) from SPIRE, and its developer needs Anthropic to find the keys that verify them. The store already runs the SPIRE OIDC Discovery Provider, a helper that publishes the trust domain's signing keys, at a public HTTPS address.

For Claude API Workload Identity Federation, register that public URL as a federation issuer in `discovery` mode:

```json
{
  "name": "spire-prod",
  "issuer_url": "https://oidc-discovery.prod.example.com",
  "jwks": { "type": "discovery" }
}
```

Anthropic fetches `/.well-known/openid-configuration` from that URL, then follows the `jwks_uri` in the response to retrieve the trust domain's signing keys. The values are the same whether they are entered in the Claude Console's **Connect workload** wizard or sent to the Admin API.